What do you send on turn one, when you want Claude API cache diagnostics active but hold no earlier response `id`? Leaving out the `diagnostics` object is the wrong move, since the API would then store no fingerprint for turn two to be compared with. Include the object and give it an empty reference instead. No comparison takes place on that turn, but the request is opted in. In JSON the setting is `"previous_message_id": null`, and in the Anthropic Python SDK it is this argument:

```python
diagnostics={"previous_message_id": None}
```